Keeping a Claude API key out of source control is simple in Python, because the key doesn't have to appear in the code. Place it in a `.env` file and load that file with the python-dotenv package:

```bash
ANTHROPIC_API_KEY="my-anthropic-api-key"
```

The client can then be built with no `api_key` argument:

```python
from anthropic import Anthropic

client = Anthropic()
```

This works because the Anthropic Python SDK defaults to the value of the `ANTHROPIC_API_KEY` environment variable.